**How to get feedback on an MCP authorization proposal**

Suppose you are drafting a SEP, a proposal for the Model Context Protocol's SEP process, that would let MCP servers advertise a scope for each tool. The MCP Authorization Interest Group (Auth IG) is the place to test it.

1. **Confirm the topic fits.** Scope and permission granularity is in scope: whether and how servers should advertise fine-grained per-tool or per-resource scopes, and how clients should request them and present them. Granularity beyond scope strings also counts, including Rich Authorization Requests, structured denials, and remediation hints.

2. **Lead with the problem.** Part of the group's mission is deciding whether a real-world authorization problem is worth solving and whether MCP is the right place to solve it. Problem statements, use-case catalogues, and recommendations go in `#auth-ig` threads and on SEP pull requests, where SEP authors can use them.

3. **Remove business-sensitive material.** Under the MCP Antitrust Policy, competitively sensitive or non-public business information stays out of the group's discussions.

4. **Present the work.** Bring the SEP, an ext-auth extension draft, a reference implementation, or a demo to the group's call or to a thread in `#auth-ig`. You can do this before the SEP process begins and again while it is under way.

5. **Use the meeting notes.** The group's rough consensus is written into them, and sponsors and Core Maintainers can draw on that record.

6. **Follow the SEP process for a decision.** A warm reception from the Auth IG is a signal of support, not an approval. Sponsorship follows the SEP guidelines, and only Maintainers and Core Maintainers accept SEPs or extensions.